Suppose a garden-center chain upgrades its plant-care chatbot to the `anthropic` Python SDK 1.x some time after 2027-01-22. One call pins Claude Opus 4.5 on the Claude API and passes a randomness value. The developer starts debating whether to delete that value or move it somewhere else.

That question comes second. Opus 4.5 retires on 2027-01-22, and a call pinned to a model that its platform has retired needs a replacement model before anything else. The replacement then settles the fate of `temperature`, `top_p` or `top_k`.

With Claude Opus 4.6 or Sonnet 4.6 on API version `2023-06-01`, a setting the code visibly depends on can survive as `extra_body={"temperature": 0.2}`. With Claude Opus 4.7 or later it must be deleted, because those models return a 400 for any request carrying it. Retirement is judged per platform: Amazon Bedrock and Google Cloud Vertex AI set their own schedules.